**I'm new to security operations tooling. What has Uptycs built with Claude, and how does it fit with the rest of their platform?**

Uptycs delivers an AI security assistant powered by Claude. Its listing in Powered by Claude, Anthropic's curated directory of businesses that use Claude, says the platform unifies CNAPP (cloud-native application protection platform) and XDR (extended detection and response) through a centralized security data lake. According to Uptycs, that unification is what enables natural conversation-driven investigations, in which a security team looks into an issue by conversing with the assistant. The directory places Uptycs in two categories, Cybersecurity and Data and analytics.